**Switched my hook to `"shell": "powershell"` and now `$CLAUDE_PROJECT_DIR\.claude\hooks\check.ps1` isn't found. Isn't that the normal variable?**

That bare spelling doesn't work in a Claude Code PowerShell hook. PowerShell evaluates `$CLAUDE_PROJECT_DIR` to `$null`, so the project-root part of your path vanishes and the script path is left without its prefix.

Use one of the two supported spellings instead: `${CLAUDE_PROJECT_DIR}` with braces, or `$env:CLAUDE_PROJECT_DIR`. Keep the path in double quotes, since PowerShell won't expand variables inside single quotes. A corrected hook looks like this:

```json
{
  "type": "command",
  "shell": "powershell",
  "command": "& \"$env:CLAUDE_PROJECT_DIR\\.claude\\hooks\\check.ps1\""
}
```

With that change the command resolves to `check.ps1` under your project's `.claude\hooks` folder.